**Q: What is Bolt, exactly? I keep seeing it mentioned alongside Claude.**

Bolt is a vibe coding tool made by StackBlitz, meaning you describe the software you want in natural language and it builds the full application. Integrations for databases, payments and deployment are built in. The link to Claude is that Bolt is powered by the Claude Agent SDK, a collection of tools that helps developers build agents on top of Claude Code. Anthropic profiled Bolt in a customer case study, listing the company as a North American software startup and the product it uses as the Claude Agent SDK.